# Questions about permanent deletion in an EFS Amazon S3 bucket

Enterprise Frontier Safeguards (EFS), which is in beta, can write to customer-owned storage: an Amazon S3 bucket in your own account that Anthropic reaches through IAM roles. These answers cover what those roles can erase for good.

**Does a delete by the maintenance role destroy the object?**
No. The bucket keeps versions, so that delete only places a delete marker over the object, and the old version remains. At least 3 days later the lifecycle rules permanently delete the old version, and after that they remove the marker.

**Can anyone skip the wait under `slab/`?**
Nobody can, provided that versioning stays on and the bucket policy still contains `NobodyHardDeletesSlabVersions`. The statement denies `s3:DeleteObjectVersion` under `slab/` to every person and role, and Anthropic's roles aren't exempt. That leaves the lifecycle rules as the only way a `slab/` version is permanently deleted.

**Could Anthropic's roles lift that protection?**
They can't. The bucket policy, versioning and the lifecycle rules are all beyond what Anthropic's roles can change.

**Are other prefixes guarded the same way?**
The bucket policy has no equivalent statement for them. The media-erasure role can permanently delete object versions under `media/`. The transcripts and review roles can permanently delete Transcripts, Safety Cases, summaries and Safety Notices. Your team's responses are the exception, because those roles can't permanently delete them.

**Our bucket has a `safeguards-data/` prefix. Do the answers change?**
Each answer carries over to the same prefixes beneath it. What holds for `slab/` also holds for `slab/` under `safeguards-data/`, and likewise for `media/`.